Browsing a site, editing a document or moving a file through Claude's computer use tool depends on the right programs already being present in the sandbox, so applications such as Firefox, LibreOffice, file managers and text editors come preinstalled. Claude also needs those programs to appear within a graphical interface that stays consistent. A lightweight Linux desktop supplies it, built from the Tint2 panel and the Mutter window manager.